A fine-tuned Claude 3 Haiku, customized in Amazon Bedrock with a business's own training data, encodes company and domain knowledge, according to Anthropic's July 10, 2024 announcement. Anthropic says this allows the model to excel, compared to more general models, in areas crucial to the business. Its examples of domain-specific actions are classification, interactions with custom APIs, and industry-specific data interpretation.